"My server folder is ready. How do I turn it into one file, and how will I know if I got the description file wrong?" A museum archivist asks this after building a local tool that searches scanned catalogue cards on the office machine.

One command covers both concerns, according to the build-mcpb skill in Anthropic's mcp-server-dev plugin:

```bash
npx @anthropic-ai/mcpb pack
```

`mcpb pack` does two jobs. It zips the MCP server's directory, which suits the format, since an MCPB bundle (a local MCP server packaged with its runtime) is a zip archive with the `.mcpb` extension. It also validates `manifest.json` against the schema. That manifest holds the bundle's identity, entry point, config schema and compatibility, and the host reads it to launch the server, so the archivist's description file gets checked while the archive is being built.